When an internal Model Context Protocol (MCP) server expects credentials, a Claude Managed Agents (beta) integration that wraps it as custom tools (tools your own code runs) supplies them at the MCP transport level. You configure the setting that the transport is given, and its name depends on the language. PHP and Ruby call it `headers`, C# calls it `AdditionalHeaders`, Rust uses `.custom_headers()`, and Java uses `.customizeRequest()`. Go takes an `HTTPClient`, TypeScript takes `requestInit`, and Python takes an `http_client`.